# The four summary metrics of the Claude Code analytics dashboard

The Claude Code analytics dashboard for Claude for Teams and Claude for Enterprise has four summary metrics. Two describe merged work, and two describe edits made while using Claude Code.

## Merged work

These figures are contribution metrics, which measure pull requests (PRs) and code shipped with Claude Code's help. Contribution metrics are in public beta on these two plans and rely on the GitHub integration. Activity through the Claude Console API or third-party integrations is outside their scope.

**PRs with Claude Code** counts merged PRs in which at least one line was written with Claude Code. It appears on two cards: one gives the number of such PRs, and the other gives their share of all merged PRs.

**LOC with Claude Code** adds up the lines of code (LOC), over all merged PRs, that were written with Claude Code assistance. It includes only "effective lines", meaning lines that have more than 3 characters after normalization.

## Edits

**Suggestion accept rate** looks at permission decisions for the Edit, Write and NotebookEdit tools and reports the percentage that were approvals. An approval granted by a permission mode, a rule or a hook counts toward the rate.

**Lines of code accepted** totals the lines that the Edit and Write tools added or removed in edits that were accepted. Rejected suggestions are excluded, and deleting accepted lines afterward does not lower the figure.

The tool lists differ: NotebookEdit is named in the accept rate, while the accepted-lines total is defined over Edit and Write.